An agency owner, Celeste, wants a per-client summary of what each agent job consumed. Her developer has been estimating token counts from the length of the output.

Reported figures are available when the job's session is archived. Archive Session, the Claude Managed Agents beta endpoint at `POST /v1/sessions/{session_id}/archive`, returns a session whose `usage` object reports:

- `active_seconds`
- `input_tokens`, `output_tokens` and `cache_read_input_tokens`
- `cache_creation`, holding `ephemeral_1h_input_tokens` and `ephemeral_5m_input_tokens`
- `list_cost`, holding `amount` and `currency`
- `server_tool_use`, holding `web_fetch_requests` and `web_search_requests`

The `amount` in `list_cost` is a string, such as `"2500"` in the example response, where `currency` is `USD`. A separate `stats` object reports `active_seconds` and `duration_seconds`. Since `active_seconds` appears in both objects, the developer should label each column by its origin, and read `duration_seconds` from `stats`.